# Decision Guide: Does a Subagent Keep Its Own Context?

Anthropic's single-agent-loop-kit helps fold specialist subagents into one main agent. Its audit step lets a subagent retain a separate context only when one of three tests passes, and each test must be backed by a number or a code line.

**Test 1: Context.** Does the subagent read far more than the main agent needs afterwards, such as logs, long documents or big search results? As a rough guide, tens of thousands of tokens per call qualifies and a few thousand does not. Before accepting a pass, ask whether the tool could return less by filtering, searching or paginating. If so, `fold` (turning the subagent into a skill or tools in the main agent) with a better tool is often the better plan, and the matter goes to the owner as an open question.

**Test 2: Parallel or independent work.** Do several fresh contexts explore separately, or does one check another's work without seeing how it was produced?

**Test 3: Overload or conflict that skills cannot fix.** Does the main agent measurably pick the wrong tools with everything loaded, or do the instructions truly contradict each other?

**Reasons that do not count:** another internal team owns it (ownership moves to the skill and its eval); it has a persona (one agent should have one voice); its prompt is long (a skill's body loads only when needed); it has many tools (tool search loads definitions on demand); its steps are fixed (that is a workflow, so it gets `fold`, with the fixed part in a tool and the judgment in a skill).

**If a test passes** and the job fits one brief and one bounded call, the verdict is `as-tool`, even when the subagent is already reached by tool call. The main agent gets a structured result and keeps the conversation.